# Worked example: steering a long analysis in Claude Science

A postdoc attaches several data files to a chat with Claude Science turned on, where Claude analyzes data by writing and running code. She expects the job to be long.

**Getting a plan.** Claude might have offered a plan unprompted, as it may do ahead of long work or when a choice is the user's to make. She doesn't wait to find out and writes, "Show me a plan first." On a small task last week she had done the opposite and asked Claude to skip the plan. Both requests are allowed.

**Responding to it.** The plan lists the steps in an order she dislikes. She could tell Claude what to change, or she could edit the plan herself. She tells Claude to move the data cleaning earlier, reads the revision, and approves it. Approval is what lets Claude start.

**Starting in Manual.** The permission setting in her message box is on **Manual**. When Claude needs a tool it hasn't used yet, it asks her first, and it does the same before opening a new site.

**Moving to Auto.** After a few of these questions she wants the work to proceed without her, so she switches the setting to **Auto** in the middle of the chat. Claude now continues without stopping to ask about each step, with automated safety checks running before most of its actions.

When the figures arrive, she checks the results herself before relying on them, because Claude can make mistakes.